# Code review: a team's setup for Claude Code background sessions

This change prepares a git repository for background sessions, the Claude Code conversations listed in agent view (`claude agents`, research preview). Four comments follow.

**1. Launch command**

```bash
claude --name --bg "fix the flaky test"
```

`--name` expects a value, and `--bg` occupies that slot, so Claude Code won't read it as the flag. The same is true after a bare `--` separator. In an ambiguous spot, such as behind combined short flags, nothing starts and the command exits with `Couldn't tell whether --bg is a flag or text here`. Please lead with the flag:

```bash
claude --bg --name "flaky-test-fix" "fix the flaky test"
```

**2. `.claude/settings.json`**

```json
{
  "worktree": {
    "bgIsolation": "none"
  }
}
```

This switches off worktree isolation, so background sessions would edit the working copy itself instead of moving into a git worktree first. The setting is meant for repositories where worktrees are impractical. Ours handles them well, so remove it.

**3. Subagent definition**

The description assumes each subagent edits separately, but nothing requests that. A subagent takes over its session's working directory, which means its changes land in the session's worktree once the session is there. For a worktree of its own, add this to the frontmatter, or pass `isolation: "worktree"` when spawning it:

```yaml
isolation: worktree
```

**4. `CLAUDE.md`**

The new line says developers commit and push themselves. Confirm that this is intended. Without it, after code changes in a worktree it entered, Claude commits unprompted, pushes the branch if there is a remote, and opens a draft pull request when the task calls for one, labelled `#N` on the row. That keeps work alive after the session and worktree are deleted. With this line, or a similar instruction in the task or memory, Claude leaves git to us.